**Q: I assumed I could just give the amendment-history skill a CLM ID and skip uploading anything. Is that how it works?**

Not yet. In the commercial-legal plugin of Anthropic's claude-for-legal repository, the amendment-history skill lists input by CLM ID and input by document repository link, but both are marked "coming soon". The file route without that label is direct upload, and the skill accepts multiple files in one invocation, so the base agreement and all its amendments can go in together:

```
/commercial-legal:amendment-history acme-msa.pdf amendment-1.pdf amendment-2.pdf
```

If you provide no documents at all, the skill tells Claude to ask you for them.